**I've been using `quickdesign ad-creator` a lot, and I assumed it arrived in the same release as video generation. Is that right?**

Yes. The README roadmap for `@quickdesign/cli`, QuickDesign's command-line interface, puts both in v0.2, which it marks complete. That release added four commands. `video` covers Sora 2, Kling, Seedance 2.0 including reference-to-video (r2v), UGC, and upscale. `brand` pairs a website scraper with Brand DNA extraction streamed over SSE. `ad-creator` produces either a single concept ad or an Advantage+ batch, which fans out 16 concepts in parallel. `design` lists, gets, deletes and downloads saved creatives by talking directly to PostgREST. One video feature came later: the roadmap lists `video subtitle` under v0.3.